Should async tools be configured on the agent or on the session? Most tool settings in the minimal Claude Managed Agents (beta) Java example, such as the permission policy and the web tool switches, are part of agent creation. Async tools are the exception and get enabled as the session starts:

```java
import com.anthropic.models.beta.sessions.BetaManagedAgentsSessionAsyncToolsEnabledParams;

// on SessionCreateParams.builder()
.asyncTools(BetaManagedAgentsSessionAsyncToolsEnabledParams.builder().build())
```

The value handed to `.asyncTools(...)` is an empty build of `BetaManagedAgentsSessionAsyncToolsEnabledParams`.